Before his four game developers add anything to Claude, studio lead Tomasz writes down what each add-on contains, so that everyone knows what they are getting. One of them has asked for help with working in Sentry from a terminal, and Tomasz needs a line for his inventory.

The add-on in question is the Sentry CLI plugin in the Claude marketplace, and the "What's included" part of its listing shows a single item. That item is labeled as a skill and is named `sentry-cli`. According to its description, it is a "Guide for using the Sentry CLI to interact with Sentry from the command line", where CLI means command-line interface. Tomasz's entry can therefore be short: one plugin, Sentry CLI, holding one skill, `sentry-cli`, whose content is guidance on operating Sentry's command-line tool.